Meera runs a small legal-research tool that sends the same long style guide to Claude with every question her users ask. Her bill keeps climbing and answers feel sluggish, and she suspects Claude is working through that guide from scratch each time.

The feature for her case is prompt caching. It stores the computational work Claude does on messages so that follow-up requests can reuse it, and requests that use cached content are both cheaper and faster to execute. Meera marks the end of the guide with a cache breakpoint, which is a `"cache_control": {"type": "ephemeral"}` entry on a block. The savings apply only when later requests repeat the content up to and including that breakpoint identically, and only when the cached content reaches the model's minimum length (4,096 tokens for Claude Haiku 4.5).